A finance analyst named Tobias built a monthly report of Claude usage credit caps, and every figure looks a hundred times too large. A cap he expected to read as 250.00 shows up as 25000.

His data comes from the Claude Compliance API feed at `GET /v1/compliance/activities`. On the activities `extra_usage_spend_limit_created` and `extra_usage_spend_limit_updated`, `amount` is the monthly credit limit in minor units, such as cents. If the unit is cents, 25000 means 250.00, and his report has to convert it. On the updated activity, `amount` is the new limit after the change.

Both activities also have an `is_enabled` boolean, which on the created activity says whether the spend limit is enabled. `amount` and `is_enabled` are optional and can be null, so Tobias should check for a value before doing arithmetic.